**Q: We call the Claude API directly from Anthropic and all our workspaces are zero data retention. I was told that using a Mythos-class model means giving up ZDR for the whole org. Right?**

No, the setting is per workspace. Covered models (Mythos-class models and similar ones that Anthropic designates) require 30-day retention of prompts and outputs, but on Claude Platform you turn it on only for the workspaces where you want to use them.

In the developer console, go to **Workspace > Manage > Privacy Controls** and enable retention for each such workspace. Your remaining workspaces that have zero data retention (ZDR) enabled keep it. The Anthropic Trust Center has documentation on this.